`ant beta:sessions:events stream`, the command in Anthropic's `ant` CLI for following a Claude Managed Agents session (beta), prints nothing at the moment it connects. A script therefore gets no output telling it that the stream is ready. Since only events emitted after the stream opens are delivered, one sent too soon can still be missed even though the stream command was started first. The interactive shell loop (`ant` 2.14.1 or later, with `jq`) handles this by running `sleep 1` between opening the stream and sending.